**Could someone paste a working config snippet? I'm new to self-hosted Claude Managed Agents, and our MCP server has an internal-only DNS name.**

Put the same name in two lists inside the `mcp` section of the settings file:

```yaml
mcp:
  allowed_hostnames:
    - mcp.internal.example.com
  private_hostnames:
    - mcp.internal.example.com
```

Then apply the change. Both entries are needed, because by default the self-hosted server reaches an allowed Model Context Protocol (MCP) hostname only at a public address. The form is meant for names resolving into `10.0.0.0/8`, `172.16.0.0/12`, or `192.168.0.0/16`.

Check who runs the DNS records before copying it. Mark a name as private only when you control them, because whoever can edit those records can steer your server toward other private addresses on your network.